**Q: I heard that an Anthropic marketer was doing non-technical work in Claude Code. Why would he use a developer tool, and does he still?**

A: That was Austin Lau, Anthropic's growth marketing lead, and his reason was that Claude Cowork did not exist yet. He said he picked up Claude Code for long, multi-step tasks that chat wasn't equipped to handle. By his account, within a week he went from not knowing what a terminal was to building Claude Code workflows that completed 30-minute tasks in 30 seconds. His habits later shifted: in his June 3, 2026 article, "Best practices for getting started with Claude Cowork", he wrote that 90% of his work happened in Claude Cowork.